**Q: I have Canva linked to Anthropic's Small Business plugin, so both of the Canva-based skills should be fully connected now, shouldn't they?**

No, only one of them. Canva alone meets the requirement of `social-content-engine`, which can optionally use HubSpot, Mailchimp, Notion, Shopify and Trello. Its zero-connector fallback is a calendar, copy and briefs that you post manually.

`canva-creator` requires both Canva and HubSpot for its connected path, so you still need HubSpot. If Shopify or Square is connected too, the skill reads product photos and prices from the store before asking you for them. Without connectors, you give it a brief and it returns a calendar, copy and asset briefs for manual design and posting.